**Q: If I put an instruction in `CLAUDE.md` in capital letters with "MUST," Claude Code has to obey it, right?**

No. A line in `CLAUDE.md` is a non-deterministic instruction: you write it, and Claude, the model, reads it and decides what to do with the information. Your prompt and skills fall into the same category.

In practice Claude usually follows such instructions, but there is no guarantee. However strongly you word the line, whether Claude follows it on a given turn remains Claude's call. When you need a rule applied without relying on the model, Claude Code offers deterministic instructions that you configure and the harness applies, such as a hook, a deny rule or a managed setting.